Two skills rely on a list of the regulations that actually reach a company: `/reg-gap-analysis` compares each new regulation against it, and `/use-case-triage` consults it to see which regimes cover a new processing activity. The list might include GDPR, CCPA/CPRA, HIPAA, FERPA or sector-specific rules. It is gathered, together with answers about open regulator inquiries or consent decrees and about physical data location (US only, EU, multi-region), in the regulatory footprint questions of the cold-start interview in Anthropic's privacy-legal plugin.